**Q: We moved from Claude Opus 4.8 to Claude Opus 5.6 and never set effort. The default is still high, right?**

No. Claude Opus 5.6 defaults to `medium` effort. The default was `high` on Claude Opus 5, 4.8, 4.7, 4.6 and 4.5, and on Claude Sonnet 5.5 and 5. A Messages API request that leaves effort out therefore runs one level lower after the switch. To keep the old level, set `output_config.effort` to `high`:

```json
{
  "model": "claude-opus-5-6",
  "max_tokens": 4096,
  "output_config": { "effort": "high" },
  "messages": [{ "role": "user", "content": "..." }]
}
```

The Java and PHP SDKs spell the field `outputConfig.effort`, and the C# and Go SDKs spell it `OutputConfig.Effort`. Another option is to test several effort levels on your workload before you pick one.